`messages.append` runs twice after the tools have executed in a Python loop for Claude Fable 5.1 that uses turn-scoped system messages (beta, header `mid-conversation-system-clear-at-2026-08-21`). The first call adds a user turn containing only `tool_results`, the list of `tool_result` blocks. The second adds the batching reminder as a system entry that the Claude API clears at the next user message.

```python
BATCH_NUDGE = (
    "First privately list what you need next; then request every item "
    "that doesn't depend on another's result in this one response."
)

messages.append({"role": "user", "content": tool_results})
messages.append(
    {"role": "system", "content": BATCH_NUDGE, "clear_at": "next_user_message"}
)
```